**Q: My experience with AI coding helpers is that they write code and leave the building and testing to me. I assume Claude Code is the same?**

That assumption doesn't hold for Claude Code. It has direct access to your terminal and can run commands there, including executing your build script, running your tests, and installing packages. It also uses the output of those commands to decide what to do next, so a test failure or a build error becomes information for its following step. Whether it asks you before running a command depends on the permission mode you choose, which is the setting that controls how hands-on you are.